**Q: First time using the Zoom Meeting SDK here! I figured I'd put my SDK key and secret in the Electron app and have it create the auth token itself. That's the normal way, isn't it?**

The `zoom-meeting-sdk-electron` skill advises otherwise. This skill, from the partner-built Zoom plugin in Anthropic's knowledge-work-plugins repository, has a core note that reads: "Keep SDK key/secret server-side; generate SDK JWT on backend."

The token you mean is the SDK JWT, which the skill's authentication pattern uses. Under that guidance, both the key and the secret stay on your server, and your backend produces the JWT, so the Electron app holds neither credential. The skill's `examples/authentication-pattern.md` document covers SDK JWT generation and auth callbacks.